**Amazon Bedrock offers several models. Why did Humach settle on Claude?**

Humach, a customer experience provider, and its AWS partner Innovative Solutions had four reasons, according to the Claude customer case study on Humach. The first was versatility, since Claude could handle multiple use cases within a single model family. The second was accuracy: they found its responsiveness and output quality better than those of other models. Integration came third, because Claude's availability in Amazon Bedrock simplified deployment and management and fit Humach's existing AWS infrastructure. The last was cost-effectiveness: using one model family for multiple tasks spared Humach from integrating disparate solutions, saving time and resources in implementation and maintenance.